Marta administers the databases at a small logistics firm. She wants an AI agent to help her look into odd behavior in her RavenDB setup, but she is wary of handing an agent anything that could change records or settings while it investigates.

The RavenDB plugin listed in the Claude marketplace fits that worry. Its listing calls it a "Read-only MCP diagnostics server for RavenDB." Two properties matter to Marta. The server is read-only, so it serves for looking at state rather than altering it. It is also local, meaning it is not a remote hosted service. To start, she uses the "Add to Claude" link on the plugin's marketplace page and then points the server at her RavenDB cluster, after which her agent can inspect it.